**Five ways to write a ferry's departure**

Timetable notices for an island ferry line arrive as prose, and Claude extracts the sailings. The developer maintains a cleanup function because dates come back as "3 June," "June 3rd" and several other variants, and crossing lengths are just as mixed.

Structured outputs in the Claude API, which hold a response to a JSON schema, support ten string formats. For time values there are `date-time`, `date`, `time` and `duration`. For addresses there are `email`, `hostname`, `uri`, `ipv4` and `ipv6`. The tenth is `uuid`. The sailing schema, passed through `output_config.format`, can declare them:

```json
{
  "type": "object",
  "properties": {
    "departs": {"type": "string", "format": "date-time"},
    "crossing": {"type": "string", "format": "duration"},
    "booking_link": {"type": "string", "format": "uri"}
  },
  "required": ["departs", "crossing"],
  "additionalProperties": false
}
```

String length limits (`minLength`, `maxLength`) are a different matter and are unsupported.